A code reviewer checking whether a Claude Fable 5.2 request is set up for server-side refusal fallback has a short list to work through. First, the request must go through the beta messages call of the Claude API. Second, it must carry the `fallbacks` parameter, and the model named there should be `claude-opus-4-8`. Third, it must send the matching beta header. All three are needed at once for the server to move a refused `claude-fable-5-2` request to the fallback model. The header value to look for is `server-side-fallback-2026-07-01`.